# Glossary: four terms behind MCP tunnel proxy errors

These terms come up when you debug the proxy of an MCP tunnel in Claude Enterprise. A *route* ties a name, used as the connector URL's subdomain, to an MCP server's internal URL. Research preview tunnels in claude.ai follow these entries only from release 3.0.0.

**`Host` header.** On a request that reaches your MCP server, this header holds the host and port of the route's internal URL, such as `docs-mcp.example.corp:8080`. A server that refuses the value responds with 421. Put that host and port in the server's allowed hosts.

**Forwarding headers.** `Forwarded`, `X-Forwarded-*`, and `X-Real-IP` never arrive at the server. The proxy strips them from requests, along with `Cookie` and similar headers, and inserts no forwarding headers of its own. A server that derives its public URL from these headers or from `Host` needs the tunnel hostname written into its configuration.

**Wildcard certificate.** It doesn't cover an underscore, so a route named `docs_mcp` can lead to `tls handshake failed` on each request. Rename the route with hyphens, as in `docs-mcp`, and apply the change. The new name gives the connector a new URL, so add the connector with that URL afterward.

**Egress policy.** This is an option of the Helm chart. While it's on, a server that triggers `upstream connection failed` or `DNS lookup failed` must also appear in `networkPolicy.egress.mcpServers`, a top-level chart value. A default rule allows all pods in the release's namespace, and that rule ends when the list gets its first entry. When you fill an empty list, include your other servers in the same edit.